**What are Epic's "medical event models"?**

Medical event models, as Seth Hain described them, are AI models trained specifically on real-world health records rather than general web text. Hain, SVP of R&D at Epic, the healthcare technology company behind MyChart, said at Anthropic's "The Briefing: Enterprise Agents" that Epic was building these models internally. He raised them when Anthropic's Jonathan Dahlberg asked what was ahead for healthcare and AI, presenting them as work beyond the immediate opportunity he saw for agentic AI to help patients, clinicians and health system operators.